Skills kept under `.claude/skills` at a repository's root load automatically when that repo is mounted as a `github_repository` resource in Claude Managed Agents (beta). Three conditions govern this. Discovery runs once per session. It reads the repository state checked out at session start, so a skill committed partway through the session is not discovered in that session. And it happens in cloud sandboxes only.